**I learn best from numbers. Can you show me a worked case of why one chunk gets picked over another in RAG?**

Claude Academy's "Building with the Claude API" course has one for retrieval-augmented generation (RAG). It uses an imaginary embedding model that outputs two numbers: how medical the text is, then how much it concerns software engineering.

A question about what the software engineering department did this year embeds as roughly [0.1, 0.89] and normalizes (scales to length 1.0) to [0.112, 0.993]. Cosine similarity, where values near 1 mean high similarity, comes to 0.983 against the software engineering chunk and only 0.398 against the medical research chunk. The vector database therefore returns the software engineering chunk.